`attributionProject` is the settings-file key that tells Claude Code which Claude Enterprise project its spend belongs to:

```json
{ "attributionProject": "PROJECT_ID" }
```

`PROJECT_ID` is the part of the project's URL that follows `/project/`, stopping at any question mark. The line goes in `.claude/settings.json` in a repository, or in `~/.claude/settings.json` to apply across repositories. A repository's setting takes effect only after the folder is trusted when Claude Code asks. Keep the file valid JSON, because a stray comma can break Claude Code on that computer.